**A parking app can no longer demand a lookup**

To be sure that drivers get live availability, a parking app requires Claude to call `find_spaces` on every message. On a different model, the Claude API answers with a 400 `invalid_request_error`:

```text
tool_choice: type "tool" and "any" are not supported for this model.
```

The message means that this model doesn't support forced tool use, which covers both `tool_choice: {"type": "any"}` and `tool_choice: {"type": "tool", "name": "..."}`. Swapping one for the other won't help, since both are rejected. The token counting endpoint rejects them on these models too, so any code that counts tokens for the request needs the same edit.

Two values work: `auto`, which is the default, and `none`. The parking app needs its tool, so it should use `auto`, ask for `find_spaces` in a `user` message, and check that Claude calls it.